**How to filter a usage or cost report by project tag with the SDK or the `ant` CLI**

These steps apply to the Usage and Cost Analytics API on Claude Platform, where reports by project and project tag are in beta (header `analytics-usage-cost-2026-08-24`). A project tag is a key with a value, such as `cost_code` set to `CC-4410`.

1. **Build the `tags` parameter.** It is `--tags` in the CLI and `Tags` in C# and Go. Nest each key and its list of values under `claude_project` (`claudeProject` in Java and PHP, `ClaudeProject` in C# and Go). This JSON uses two example keys:

```json
{"claude_project": {"cost_code": ["CC-4410", "CC-4420"], "team": ["R&D"]}}
```

2. **Check the logic.** Values under one key are joined with OR, and separate keys are joined with AND. The example selects usage whose `cost_code` is either listed value and whose `team` is `R&D`.

3. **Count the values.** The maximum is 20 tag values across the whole request, and going over returns a `400` error. The example uses three.

4. **Leave special characters alone.** Pass `R&D` unencoded, because the SDK and the `ant` CLI encode keys and values for you. Manual URL-encoding belongs only in URLs that you write yourself.

5. **Select untagged usage if you need it.** An empty string as the value matches usage that has no value for the tag. If your organization never created the key, the empty entry matches all usage and an actual value matches nothing.

6. **Add project filters or grouping.** Pass project IDs in `claude_project_ids` (CLI `--claude-project-id`). To group, give `group_by` (CLI `--group-by`) the text that would follow `group_by[]=` in a URL, such as `claude_project_id` or `tags.claude_project[cost_code]`.